**The Claude Code communications kit: what it contains**

Claude Code is Anthropic's AI coding agent, and the Claude Help Center publishes a communications kit for organizations that are rolling it out to their developers. The kit has three parts, arranged in the order a rollout team needs them.

Part 1 is the launch announcement. It holds one primary message, written once as an email and once as a Slack post, along with swap-in variants for an executive-sponsored send and for pilot groups. Part 2 is a "tips and tricks" drip campaign of twenty messages packaged as ready-to-paste Slack or Teams posts. Part 3 is a quick-reference FAQ and link directory.

The primary message in Part 1 is the standard org-wide announcement, and it does four jobs. It explains what Claude Code is, gets readers running in two minutes, hands them one concrete task to try, and answers "where does my code go?" before anyone has to ask. The executive variant is much narrower by design. It carries a single ask, which is ten minutes to install Claude Code and run it on one real task, and it includes neither a feature tour nor an FAQ. The how-to is left to the standard announcement and to the company's `#claude-code` channel.

None of the messages is finished copy. Each is a draft that an organization should rewrite in its own voice before sending, swapping the example tasks for real bugs and modules from its own codebase and filling in every [bracketed placeholder], such as [Owner name] or [module]. The kit's reasoning is that adoption is driven by announcements that read as though someone at the company wrote them.